**Vertex AI direct in Claude for Microsoft 365**

Vertex AI direct is the connection path on which the Claude Office add-in authenticates through Google OAuth and calls Google Cloud Vertex AI directly. During setup, a Google OAuth client is created for the add-in. The user signs in with the Google account that the admin authorized via that client, and the add-in then sends its calls to Vertex AI with no intermediary gateway.